**`client.beta.agents.create` and the version number (Claude Managed Agents, Python SDK)**

`client.beta.agents.create` creates a Claude Managed Agents agent from a name, a model and a system prompt. The returned agent already has `version: 1`, although the call never asks for a version.

```python
from anthropic import Anthropic

client = Anthropic()
agent = client.beta.agents.create(
    name="ticket-triage",
    model="claude-sonnet-5-5",
    system="You are a support-ticket triage agent for a usage-billed API product.",
)
print(agent.version)  # 1
```

Each later update produces a new immutable version under the same `id`. That version number is what callers use to pin sessions and to roll back.